**Mock interview: diagnosing a failed client-side fallback retry**

*Interviewer:* An app on the Claude API uses client-side fallback, the beta SDK middleware that retries refused requests on listed models. A retry comes back with a 400 error. Where do you begin?

*Candidate:* I confirm that the models are supported. The list is claude-fable-5, claude-fable-5-1, claude-fable-5-2, claude-mythos-5, claude-mythos-5-1, claude-mythos-5-2, claude-opus-5, claude-opus-5-5, claude-opus-5-6, claude-sonnet-5-5, claude-sonnet-5-6 and claude-haiku-5-5.

*Interviewer:* They are. Why would a retry fail when the first request was valid?

*Candidate:* The retry repeats the first request's settings, and the fallback model might not take them. I would suspect `speed: "fast"` early, since it commonly causes this.

*Interviewer:* How do you see what was sent?

*Candidate:* I add SDK middleware registered after the fallback middleware. It observes all requests, so I can log every attempt.

*Interviewer:* The error names a field. What then?

*Candidate:* I edit the fallback entry for that model. A new value there overrides the original on the retry, and `null` strips the field out.

*Interviewer:* Does that always take effect?

*Candidate:* Not in every stream. The Java, Ruby, TypeScript and C# SDKs honor only an entry's `model` and `speed` when streaming.

*Interviewer:* How do you verify the fix?

*Candidate:* The response's `model` and its `fallback` blocks show which models ran. To learn whether the credit applied, I read `usage.fallback_credit`, and I do that on a non-streaming response.